# How to Move an Existing Linear Bridge to the Quickstarts Version

These steps are for anyone who set up the old Linear × Claude Managed Agents example from the claude-cookbooks repository and is switching to the version in claude-quickstarts. The example is a bridge that connects Linear to Claude Managed Agents, Anthropic's hosted runtime for stateful, tool-using agents. According to the claude-cookbooks README, the bridge itself works as it did before, but four things differ: agent and environment setup, the Anthropic webhook route, the configuration file, and which workspaces may install the agent. The first three each call for a step below.

**1. Put the configuration in `.env`.** The old version took its settings from `.env.local`. The quickstarts version reads `.env` instead, so that is the file where the settings have to be.

**2. Create the agent and environment with the setup script.** The command `bun run setup` is gone. Definitions for the agent and its environment now live in YAML files matching `agents/linear-assistant/*.yaml`, and they are created with a shell script and the `ant` CLI:

```
./agents/setup.sh
```

**3. Update the webhook endpoint.** The route for Anthropic's webhooks was renamed. Open Claude Console → Manage → Webhooks and change the endpoint URL so that it uses the new route:

```
old: /cma-webhook
new: /managed-agents/webhook
```

The fourth difference concerns installation: the first Linear workspace to install the agent owns the bridge, so the order of installs now matters.